**Reaching Claude Opus 4.6 through US regions from TypeScript**

To send TypeScript traffic to Claude Opus 4.6 over the US regional endpoint (CRIS) of Amazon Bedrock's `bedrock-runtime`, point the client at `us-west-2` and await a message request whose model ID begins with `us.`.

```typescript
import AnthropicBedrock from "@anthropic-ai/bedrock-sdk";

const client = new AnthropicBedrock({ awsRegion: "us-west-2" });

const message = await client.messages.create({
  model: "us.anthropic.claude-opus-4-6-v1", // Regional prefix
  max_tokens: 256,
  messages: [{ role: "user", content: "Hello, world" }]
});
```

The region option is camelCase (`awsRegion`), while `max_tokens` keeps its underscore. Because this model doesn't support API version `2026-10-21` on Bedrock, stay on major version 0 of the package that supplies `AnthropicBedrock`, `@anthropic-ai/bedrock-sdk`.